**We're pinned to an `@anthropic-ai/sdk` release older than 0.121.0. A streamed tool call got cut off partway and the tool executed with half its content. How do I prevent that?**

Releases before 0.121.0 run a turn's tools even when the input was cut off, and schema validation may not catch it, because a truncated input can still match the schema. The guard is `stop_reason`, the field that says why Claude ended its turn. In the TypeScript tool runner's streaming loop, read it after `finalMessage()`. If the turn contains a tool call, continue only on `tool_use` or `pause_turn` and stop on anything else:

```typescript
const message = await messageStream.finalMessage();
const hasToolUse = message.content.some((b) => b.type === "tool_use");
if (hasToolUse && message.stop_reason !== "tool_use" && message.stop_reason !== "pause_turn") {
  throw new Error(`tool input cut off by ${message.stop_reason}`);
}
```

Here `messageStream` is the per-turn stream from `for await (const messageStream of runner)`. Also stop on `refusal` or `schema_enforcement_failed`.